The connect token of an MCP tunnel in Claude Enterprise lets a tunnel client connect to the tunnel and receive the tunnel's requests. A tunnel client is counted as each pod or host that runs the tunnel stack. The token has a lifetime of 90, 180, or 365 days, selected by the Owner who creates it in claude.ai. Upkeep takes two steps: an Owner creates a new connect token, and you replace the old one with it.